Setting `stderr=subprocess.STDOUT` on the shell process for the Claude API bash tool merges the error stream into standard output, in order. In Anthropic's Python example it is passed when the persistent bash process is started:

```python
self.process = subprocess.Popen(
    ["/usr/bin/env", *unset, "/bin/bash"],
    stdin=subprocess.PIPE,
    stdout=subprocess.PIPE,
    stderr=subprocess.STDOUT,  # interleave errors with output, in order
    start_new_session=True,
    text=True,
)
```

(`unset` holds the `-u` flags that drop Anthropic credentials.) The output returned to Claude then shows each error message at the point where it occurred.